The three-step pattern in the Zoom plugin's Video SDK Linux guide consists of getting a singleton or helper, implementing a delegate, and subscribing and using. According to the guide, which belongs to the Zoom plugin for Claude in Anthropic's `knowledge-work-plugins` repository, the pattern applies to ten feature areas: video subscription, audio processing, screen sharing, raw data capture, raw data injection (virtual devices), recording, live streaming, transcription, commands and chat.